**`group_type`: kept as a query parameter, dropped as a response field**

`group_type` plays two parts in the Claude Admin API's rate-limit endpoints, and API version `2026-10-21` changes only one of them. The query parameter on the rate-limit list endpoints works as before. The response field is gone, replaced by `group.type`. That replacement affects listing organization rate limits, listing workspace rate limits, and the response returned after setting a workspace's rate limits.